**Q: Once a Slack search turns up a relevant message, how does the agent get the conversation around it and work out who said it?**

The slack-search skill, part of the partner-built Slack plugin in anthropics/knowledge-work-plugins, names three follow-up tools for use after relevant messages are found. When the message is threaded, `slack_read_thread` retrieves the full thread context. To see the messages surrounding a result, the skill uses `slack_read_channel` with `oldest` and `latest` timestamps. And when a user's ID appears in the results, `slack_read_user_profile` identifies who that user is.